**Headless does not always mean foreground**

Having no live chat is not enough to decide how a hill-climbing eval of a Claude-powered app should start. Of the two headless modes for `/claude-api hillclimb`, one remains open: a persistent SDK session, which backgrounds the eval using `run_in_background: true`. The other finishes after a single shot and takes its background work down with it, so an eval left in the background would be stopped early. Foreground execution is required for that second mode, the one-shot `-p` run.